**What does one external key entry look like?**

*Before I build a dashboard on the Claude API's `GET /v1/organizations/external_keys`, what fields can I expect on each key?*

The example 200 response for List External Keys shows nine fields on an item in `data`: `id`, `attachment`, `created_at`, `display_name`, `geo`, `provider_config`, `type`, `updated_at` and `user_profile_id`. The example item looks like this:

```json
{
  "id": "ekey_01SDCCSbTxrXDpWc1phhtcfK",
  "attachment": {"type": "attached"},
  "created_at": "2024-10-30T23:58:27.427722Z",
  "display_name": "prod-us-key",
  "geo": "us",
  "provider_config": {
    "kms_arn": "arn:aws:kms:us-east-1:111122223333:key/abcd1234-5678-90ab-cdef-000011112222",
    "type": "aws",
    "region": "us-east-1",
    "role_arn": "arn:aws:iam::111122223333:role/anthropic-cmek"
  },
  "type": "external_key",
  "updated_at": "2024-10-30T23:58:27.427722Z",
  "user_profile_id": "uprof_01SDCCSbTxrXDpWc1phhtcfK"
}
```

These values are samples from an example response, so your organization's keys will carry their own.